**Mapping JWT claims to the MCP TypeScript SDK's `AuthInfo`**

Once a JWT passes validation, its claims have to be handed to the Model Context Protocol (MCP) TypeScript SDK in the shape it expects. In the protocol version 2026-07-28 example, `exp` becomes `expiresAt`, the space-separated `scope` string becomes the `scopes` array, and `sub` travels in `extra: { sub: payload.sub }`. The `client_id` claim fills `clientId`, with `azp` used when it is missing. The raw `token` and the server URL as `resource` complete the object. Its type is `AuthInfo`, and the function producing it is `verifyAccessToken`:

```typescript
import type { AuthInfo } from "@modelcontextprotocol/server";

async function verifyAccessToken(token: string): Promise<AuthInfo> {
  // verify the JWT, then return the mapped fields
}
```